**Runbook: the days after user profile IDs go live**

Use this after deploying code that sends each end customer's user profile ID (`uprof_…`) on Claude API requests. The usage report steps apply to the Claude API and Claude Models on Google Cloud (Anthropic managed), and they rely on the Usage and Cost Analytics API, which is in beta.

**1. Expect disruption in open conversations.** This concerns `passthrough` profiles, used for companies that buy API access from you. Conversations that began before the ID was sent can lose earlier thinking blocks, their token counts can omit those blocks, and continuing a message thread returns `404`. Do not roll back; keep sending the ID.

**2. Wait for the data.** Usage usually shows up within 4 hours, but allow as long as 24.

**3. Pick a short window that starts after the deploy.** One day works. Longer ranges risk a timeout and mix in traffic sent before IDs existed.

**4. Query with two groupings.** Send `group_by[]=user_profile_id`, `limit=1000` and no `time_bucket_width`, and group by `product` as well. The row whose `user_profile_id` is `null` holds unattributed usage, including usage that isn't a request, such as code execution container time. Discarding rows whose `product` is `null` removes that part.

**5. Distrust a report with nothing but a `null` row.** It might be leaving your profiles out. Switch to other checks: count IDs in your own logs, send a malformed ID such as `not-a-profile` and a real ID down each code path, or open a request on the Claude Console **Logs** page.

**6. Account for Claude Managed Agents.** Its sessions ignore the ID header, so no end customer is attributed their usage. If customers are served that way, contact your account team.